**Following one chat through three events**

A single chat shows how Usage and Cost Analytics API reports with chat and session tags assign cost. These tags label work outside claude.ai projects, namely chats, Claude Code sessions, and Cowork sessions. The reports are in beta for eligible Claude Enterprise organizations.

**Event 1: the chat is tagged and used.** A member starts a chat outside any project, gives it `cost_code` = `CC-4410`, and runs up $50 USD. A project with the same tag value costs $200 USD. Since the chat is not in a project, its usage counts toward the value on the chat itself, and the project's usage counts toward the project's value. Both values are `CC-4410`, so the report with chat and session tags totals $250 USD. A report by project tag counts project tags alone. It shows $200 USD for `CC-4410` and lists the remainder with no value.

**Event 2: someone changes the chat's tag.** The $50 USD already spent stays under `CC-4410` in the report with chat and session tags. Changing a tag afterward doesn't reassign earlier usage.

**Event 3: someone moves the chat into a project.** Usage that takes place in the project counts toward the project's value. The earlier usage generally keeps the value it had, and the same holds for a move out of a project. One exception exists: some older usage doesn't follow this rule after a move.

The same counting applies if the chat in this story is replaced by a Claude Code session or a Cowork session.